Lena, a product lead, wants one number per design task: everything the agent used, including the moments it turned to a stronger model. Her engineer has been looping over threads and summing them by hand.

Claude Managed Agents (beta header `managed-agents-2026-04-01`) already keeps that total on the session. Consultations with an advisor, the more capable model in the agent's roster, run as separate threads, and their tokens are counted in the session-level `usage` aggregate. Retrieving the session exposes `input_tokens`, `output_tokens` and `list_cost`. In the Python SDK (`anthropic>=0.121.0`):

```python
BETAS = ["managed-agents-2026-04-01"]
total = client.beta.sessions.retrieve(session.id, betas=BETAS).usage
print(total.input_tokens, total.output_tokens, total.list_cost.amount)
```

The `list_cost` amount is an integer string in minor units of USD, so "131" reads as $1.31. Advisor cost should not be added on top of it.